After a menu redesign, a meal-kit company wants to clear out old recipe-drafting chats and projects. Its developer lists recent events with an Admin API key and intends to open and remove the matching content with that same key.

Listing and removing have different key requirements in Claude's Compliance API. The Activity Feed lives at `GET /v1/compliance/activities` and accepts either a Compliance Access Key or an Admin API key carrying the `read:compliance_activities` scope. Querying or deleting the chats, files and projects behind those activities needs a Compliance Access Key. The tool should use one from the start:

```bash
curl --fail-with-body -sS \
  "https://api.anthropic.com/v1/compliance/activities?limit=1" \
  -H "x-api-key: $ANTHROPIC_COMPLIANCE_ACCESS_KEY" \
  -H "anthropic-version: 2026-10-21"
```

Returned activities carry type-specific IDs, such as `claude_chat_id` on chat events, that identify the content.